Paragraphs of arithmetic bury the final answer in every eval transcript of a home-brewing batch calculator. The developer had been gluing the model's reasoning onto the front of each reply, and stripping the reply's table formatting for fear that it would not display.

Both habits can go. In the hillclimb state schema (v2), which Claude Platform's eval report renders, each step of a transcript is a `Turn`. For system, user and assistant turns, the `content` string is markdown, so the formatting stays. The assistant's extended thinking has its own optional string, `thinking`, which the report makes collapsible:

```json
{
  "role": "assistant",
  "thinking": "The batch doubles from 10 to 20 litres, so each amount doubles.",
  "content": "**Malt:** 4.4 kg\n\n**Hops:** 60 g"
}
```

A reviewer reads the answer first and expands the reasoning when a quantity looks wrong. Tool turns differ: their `content` holds pretty-printed arguments or results.